`isError: true` in the result of `app.sendMessage` tells an MCP App's view, one rendered instance of the app's UI in Claude, to treat the message as not accepted. A malformed request can produce this result, or it can make the promise reject instead, so the script has to handle both paths. In this TypeScript fragment, `app` is a connected `App` from the MCP Apps SDK:

```ts
let message = "Continue in the conversation.";
try {
  const { isError } = await app.sendMessage({
    role: "user",
    content: [{ type: "text", text: "Plan three dinners from milk, eggs, rice, and spinach." }]
  });
  if (isError) {
    message = "Claude didn't take the request.";
  }
} catch {
  message = "The request couldn't be confirmed.";
}
```